Before a school secretary hands off a multi-page field trip form, she wants a complete inventory of its input boxes: how many exist, which page each is on, and what kind of answer each takes.

For a PDF with fillable fields, the pdf skill in Anthropic's anthropics/skills repository has a script that builds this inventory. Its FORMS.md file tells Claude to run it from that file's directory:

```
python scripts/extract_form_field_info.py <input.pdf> <field_info.json>
```

The script writes a JSON list of the fields. Each entry carries a `field_id`, which is a unique ID for the field, and a `page` number that is 1-based, so the first page is 1. The `type` is one of "text", "checkbox", "radio_group" or "choice". The general entry format also includes `rect`, the field's bounding box on the page. Later, the IDs and page numbers in `field_values.json` must match this list.